**Editor autocomplete that matches your Claude Code version**

When you write hooks (event handlers) for a Claude Code mod, your editor can suggest and check the events, mods API methods and elements that exist in the build you actually run. Claude Code, v2.1.287 or later, supplies these TypeScript declarations itself. It generates them upon loading a mod Claude wrote for you, or upon loading a mod in an interactive session started like this:

```bash
claude --plugin-dir ./first-mod
```

The declaration files land in the mod's own `.claude-plugin/types/` directory.